Federation profiles are the recommended way to configure the `ant` CLI on Claude Platform for a workload that runs more than one command, because a profile caches the access token between commands. The alternatives are environment variables or the flags `--federation-rule`, `--organization-id`, `--service-account-id` and `--identity-token-file`, and with either of those every command exchanges the identity token again. By default, Anthropic accepts an identity token with a `jti` claim only once and rejects a second command that presents the same token. GitHub Actions tokens carry that claim.